**Q: I want Claude Code to query our database. Is that a skill or MCP? I can't tell them apart.**

Reaching the database is a job for MCP. MCP is a protocol for connecting Claude to external services. It gives Claude purpose-built tools and data access for an external system, and the MCP server handles the connection and authentication. Database queries, Slack integration, and browser control are all MCP examples.

Skills extend what Claude knows. They provide knowledge, workflows, and reference material, such as a code review checklist, a deploy workflow, or an API style guide. When the need is external data or actions, connect an MCP server; when it's knowledge or a procedure for Claude to follow, write a skill.